When an Access Transparency event is appended to your organization's transparency log (beta), it receives an integer position. That number is not part of the leaf entry's own fields, but the Activity Feed reports it on the event. Look for it only on `anthropic_access` and `cmek_preserve` events that have a leaf, since other activity types from `GET /v1/compliance/activities` never include it. The Compliance API names this value `transparency_log_leaf_index`.